Lena, an infrastructure engineer, deliberately left a Claude Code session in the Manual permission mode while editing deployment scripts. She worries that reopening it will quietly switch her to auto mode, because that is where her new sessions start.

The outcome depends on where the starting mode comes from. When a new session would start in auto mode from Claude Code's built-in default, a session that ended in Manual stays in Manual after a terminal resume. When a `defaultMode` from a settings file takes effect, Claude Code starts the resumed session in that configured mode instead, so Lena should look at her settings files before counting on Manual.

A terminal resume means `claude --continue`, `claude --resume <session-id>`, or `claude --resume <name>` with a name matching one session, without `-p`. Adding `--permission-mode` overrides the restored mode.